"What exactly am I adding here?" asks Hollis, an office manager at a small architecture practice. One of the partners wants to run the firm's project newsletter through Claude, and Hollis keeps an inventory of each tool's parts and the addresses it connects to.

For the Tinysend plugin on the Claude marketplace, the "What's included" list has three items. The first is a connector named Tinysend, which connects to mcp.tinysend.com. The other two are skills, each described by what it covers and when it should be used. The skill tinysend-newsletters handles ongoing newsletter work, such as writing drafts, sending an issue and managing subscribers. The skill tinysend-onboarding is for getting started, when a person first connects tinysend or asks what it can do.

Hollis records one connector, one address and two skills.